To write one set of frontmatter that loads in Claude Code and also clears the key check for claude.ai uploads, the Skills API and `package_skill.py` packaging, use only `allowed-tools`, `compatibility`, `description`, `license`, `metadata` and `name`. Claude Code takes each of these as written, and no unexpected-key error is raised elsewhere. These are the six fields of the Agent Skills spec. For the remaining validation rules on upload and packaging, consult that spec and the Skills API requirements.